**Claude Code error reporting when running on Bedrock or a custom base URL: on or off?**

Off. The Claude Code CLI turns error reporting off whenever its model requests go to any endpoint other than Anthropic's first-party API. Amazon Bedrock is one such endpoint, and a custom `ANTHROPIC_BASE_URL` is another. The deciding factor is where the model requests are sent. Error reporting is also disabled while a developer is signed in to a Claude apps gateway, along with usage analytics. Other client traffic follows its own rules: in a gateway deployment, version checks and WebFetch hostname checks still go to Anthropic unless `CLAUDE_CODE_DISABLE_NONESSENTIAL_TRAFFIC=1` and `skipWebFetchPreflight: true` are set.